An associate at an investment bank opens a deal data room and finds several thousand files. He has to pull out key terms, analyze them, and report to his managing director, who will ask where each finding came from.

Hebbia, the financial services AI platform powered by Claude, lists a capability for this kind of job under the name "Research, diligence, and analysis." It extracts, analyzes, and runs multi-step agents across thousands of documents and sources at once. Deal diligence, the associate's task, is one of its stated uses, alongside company and market research and deep analysis. What comes back, in the words of Hebbia's Claude Marketplace listing, is "a clear, sourced answer," which speaks to the managing director's question about where the findings came from.